**720p video in the zoom-meeting-sdk-web browser support matrix**

The browser support matrix in the zoom-meeting-sdk-web skill, part of the partner-built Zoom plugin in anthropics/knowledge-work-plugins, has two rows for 720p video in the Zoom Meeting SDK for Web. Receiving 720p is marked as working on Chrome, Firefox, Safari, Edge, iOS and Android with no condition attached. Sending 720p is also marked as working on all six platforms, but every one of those entries carries a footnote saying that SharedArrayBuffer is required.